**Do I need to upload our SPIRE signing keys before workloads can call the Claude API?**

*Total newcomer to federation here. I pictured pasting a public key into a form somewhere.*

In `discovery` mode there is nothing to upload. With Workload Identity Federation, your workload presents a JWT-SVID, which is a signed JWT carrying its SPIFFE identity, and Anthropic checks it in two parts. First, it compares the token's `iss` (issuer) claim with the federation issuers you have registered. Second, it fetches the JSON Web Key Set (JWKS) from that issuer's OIDC discovery document. The discovery endpoint has to be reachable at a public HTTPS URL. Registering the keys yourself is a separate option called `inline` mode.